Before committing to a chat library, Hiro, a freelance web developer, wants to see how an app talks to a hosted agent directly, including streaming, secrets, model choice, and one agent checking another's work.

The `roadtrip-planner/` quickstart for Claude Managed Agents, in Anthropic's claude-quickstarts repository, plans national park road trips in a Next.js chat built directly on a session, with no chat framework and no database. It shows four API features on one screen:

1. `event_deltas` token streaming through a thin SSE (server-sent events) proxy.
2. Vault credentials injected at a header or in a JSON body with `injection_location`.
3. A per-session model override with `agent_with_overrides`.
4. A `multiagent` coordinator that hands its draft to a reviewer agent on the same event stream.

Each item on Hiro's list corresponds to one of these four.